The terms of Claude's Holiday 2026 usage promotion cover both the 2x usage and the one-time limit reset. The offer has no cash value and can't be transferred. It may be removed for fraud, abuse or violation of Anthropic's terms. Although it is scheduled to run until January 3, 2027 at 4pm PT, Anthropic may end or change it early, and in that case will tell users in the app.